**Adding and removing tools mid-conversation in the Python SDK**

Support for changing tools partway through a conversation reached the Anthropic Python SDK in two steps. First, on 2026-07-24, version 0.120.0 supplied blocks for tool addition and removal and a matching event type named `tool_change`. Then, on 2026-08-07, version 0.121.0 supplied the beta value itself, `mid-conversation-tool-changes-2026-07-01`.